Running `/clear` in Claude Code and then wanting the earlier conversation back is a case that release 2.1.191 covered on June 24, 2026. That release added support for resuming a conversation from before the `/clear` command was issued. The support was built into a slash command, and the one to type after the unwanted `/clear` is `/rewind`.